Figma's vision for Figma Make, a product that builds interactive prototypes and apps out of prompts or existing Figma designs, depended on AI code generation reaching a sufficient level of quality. The Figma team pointed to one moment when that threshold was crossed and called it their breakthrough. As Anthropic's case study on Figma reports it, that moment was Claude Sonnet.